**Troubleshooting: `ArgumentError` or empty output when streaming in the Claude API Ruby SDK**

*Symptom 1: the request raises `ArgumentError`.*

Check whether the code asks for streaming by passing a flag to `create`. In the Ruby SDK, `client.messages.create(..., stream: true)` raises `ArgumentError`. Streaming, which delivers the response incrementally, has its own method. Remove the flag and call `client.messages.stream` with the message parameters:

```ruby
stream = client.messages.stream(
  model: :"claude-opus-5-6",
  max_tokens: 64000,
  messages: [{ role: "user", content: "Write a haiku" }]
)
```

If the request uses beta features, the replacement is `client.beta.messages.stream(..., betas: [...])`. That method offers the same helpers, so the reading code below applies to it unchanged.

*Symptom 2: the text loop prints nothing.*

Look at the order in which the stream's helpers are called. `stream.text` yields text pieces as they arrive, and `stream.accumulated_message` waits until the stream finishes and hands back the complete message. This sequence produces no printed text:

```ruby
message = stream.accumulated_message
stream.text.each { |text| print(text) }  # yields nothing
```

The first line consumes the stream, and after that `stream.text` has nothing left to yield. Swap the two lines so that the text is read first:

```ruby
stream.text.each { |text| print(text) }
message = stream.accumulated_message
```

With this order the text appears while Claude is generating it, and the full message is still available once the loop has ended. The ordering rule is worth checking on beta streams too, since they use the same `text` and `accumulated_message` helpers.